**Where to see what a hook did**

Details of each hook's execution in Claude Code go to a log file, with entries like the one below for a `PostToolUse` hook on the Write tool. To have that file at a known location, launch with `claude --debug-file <path>`. Alternatively, read `~/.claude/debug/<session-id>.txt` after starting with `claude --debug`, a flag that shows none of this output in the terminal.

```text
2026-07-19T02:03:24.382Z [DEBUG] "Hook PostToolUse:Write (PostToolUse) success:\nhook-ran"
```